**Can we fix flagged vulnerabilities if we only run Claude Code ourselves?**

Ahmed's mobile team uses Claude Code, but the organization never enabled Claude Code in the cloud. He wants automated vulnerability findings with suggested fixes and worries that the cloud version is mandatory.

For Claude Security, the beta scanning capability in Claude.ai for Claude Enterprise accounts, Claude Code in the cloud is optional. It changes how a fix gets run:

- With it enabled, users can run suggested fixes in the cloud.
- Without it, users copy a prompt into their own Claude Code.

One exception concerns hosting: a GitHub Enterprise Server instance must already be connected to Claude Code in the cloud before its repositories can be scanned.

An organization that already uses Claude Code in the cloud has most of the Claude Security setup complete and mainly confirms the remaining steps.